A language-learning app generates flashcard sentences through a bulk Claude job. Its script submits the job, waits a fixed twenty minutes as a guess, and then starts the import. Some nights the work has not finished by then.

A fixed delay is unreliable because Message Batches run asynchronously: most complete within 1 hour, and the maximum is 24 hours. The dependable approach is polling, which means asking for the batch's status repeatedly until it is done. In the Anthropic Python SDK:

```python
import time

while True:
    batch = client.messages.batches.retrieve(batch.id)
    if batch.processing_status == "ended":
        break
    time.sleep(10)
```

Each pass fetches a fresh copy of the batch with `client.messages.batches.retrieve(batch.id)`. When `processing_status` equals `"ended"`, the loop breaks and the import can begin. Any other status sends the script to sleep before the next check, for ten seconds in this example.